**Classic and redesigned Claude projects compared**

Since November 30, 2026, when Anthropic brought redesigned Claude projects to Team and Enterprise plans in beta, members can have two kinds of project. The projects that existed before are now called *classic projects*. They keep working as they did, members can still create them, and both kinds appear in a single list.

| | Classic project | Redesigned project |
|---|---|---|
| Structure | A folder that groups chats with files and instructions | A main chat, the coordinator, plus threads |
| How work starts | The member starts each chat | The member describes the work in the coordinator, and Claude creates threads |

In a classic project, dividing a job into chats falls to the member. In a redesigned project, Claude helps manage the work and guide it to completion. The member can watch progress in the coordinator or step into any individual thread to direct the details.

A new project opens from both the Chat and Code tabs, and it isn't shared with other members. Claude projects work on the web and in the desktop and mobile apps, so a thread can be steered from a computer or a phone.

The two kinds are linked by upgrading, which carries a limit worth knowing beforehand. When a classic project is upgraded, the original is archived. That archived original can be restored later, but work done in the new project doesn't move back into it.